**Our dashboard plots thinking-mismatch entries per Claude API request, and the line climbs as chats get longer. Is the problem getting worse?**

That chart mostly measures conversation length. Under preserved thinking, the API checks each replayed `thinking` block against the conversation that came before it. Once an edit makes a block stale, that block fails again on every later request, so the entries-per-request number can only rise as the conversation grows.

Count breaks instead. Report how many conversations have a first break, and record the turn at which that break happened. A conversation that breaks at turn 4 and continues to turn 30 is one break at turn 4, however many entries pile up afterwards.